Omar works in a large monorepo and keeps wondering whether he must add a suffix to his model ID before Claude Code can hold more of the code at once. His team connects through Google Cloud's Agent Platform (formerly Vertex AI).

For several models there is nothing to add. The following run with the 1M token context window by default on Agent Platform, without the `[1m]` suffix:

* Fable models
* Sonnet 5 and later
* Haiku 5.5
* Opus 4.7 and later

For the Fable models and Opus 4.7 and later, that default dates from Claude Code v2.1.287. Opus 4.6 and Sonnet 4.6 are not on the list and need their `[1m]` variant.

A teammate who prefers the smaller window can stay at 200K tokens with this setting:

```bash
export CLAUDE_CODE_DISABLE_1M_CONTEXT=1
```